Migrating a workload from API keys to Workload Identity Federation on Claude Platform includes a removal step as well as new settings. The Anthropic SDK stops at the first credential it finds, and the federation environment variables sit in fourth place. Two older variables sit in second place and override federation entirely when either one is set, however complete the federation setup is. Those two are `ANTHROPIC_API_KEY` and `ANTHROPIC_AUTH_TOKEN`, and both must be unset rather than blanked.

```bash
unset ANTHROPIC_API_KEY ANTHROPIC_AUTH_TOKEN
export ANTHROPIC_FEDERATION_RULE_ID="fdrl_..."
export ANTHROPIC_ORGANIZATION_ID="<organization UUID>"
export ANTHROPIC_IDENTITY_TOKEN_FILE="/var/run/secrets/anthropic.com/token"
```